`params.thinking` is where a Message Batches item carries its `block_binding` object. That object holds `prefix_mismatch_behavior`, which tells the Claude API what to do with a thinking block whose earlier content changed after Claude produced it. The setting is used with the beta header `anthropic-beta: thinking-binding-controls-2026-08-01`. This fragment of one item asks the API to drop such blocks:

```json
{
  "params": {
    "thinking": {
      "type": "adaptive",
      "block_binding": {
        "prefix_mismatch_behavior": "drop_block"
      }
    }
  }
}
```